Helm chart 3 of the Claude Enterprise MCP tunnel stack won't accept the values and images of the research preview's chart 2. Separately, an old Docker Compose `.env` can hold the previous token or key. For those two reasons, the replacement for a compromised tunnel needs a new `values.yaml` on Helm or a new directory on Docker Compose whenever the old tunnel showed the banner "This is a beta tunnel."